**Acting on a single tunnel certificate**

Reaching one specific tunnel certificate through the Claude API's organization endpoints takes two IDs in the path, first the tunnel's (`{tunnel_id}`) and then the certificate's (`{certificate_id}`). Retrieving it uses GET:

```
GET /v1/organizations/tunnels/{tunnel_id}/certificates/{certificate_id}
```

Archiving it switches to POST and adds a final `/archive` segment:

```
POST /v1/organizations/tunnels/{tunnel_id}/certificates/{certificate_id}/archive
```

The MCP Tunnels reference marks the pair Deprecated and names them Get Tunnel Certificate and Archive Tunnel Certificate, in that order.